No session should be running when you stop the old release of self-hosted Claude Managed Agents for an upgrade, on Kubernetes or Docker Compose. Have clients quit sending messages, let the remaining sessions finish, and interrupt the agent of any that won't. To check progress, use a terminal pointed at your own server and rerun `ant beta:sessions list --status running` until it lists none.